The Specter plugin for Claude, listed in the Claude marketplace under "Company discovery & research," includes ten tools whose names begin with `get_company_`. Their names cover a company's profile, intelligence, competitors, acquisitions, funding rounds, IPOs, latest revenue, latest valuation, news signals and investor interest signals:

```
get_company_profile
get_company_intelligence
get_company_competitors
get_company_acquisitions
get_company_funding_rounds
get_company_ipos
get_company_latest_revenue
get_company_latest_valuation
get_company_news_signals
get_company_investor_interest_signals
```